Marking an API key as `"inactive"`, `"archived"` or `"active"` through the Claude API takes a `POST` to `/v1/organizations/api_keys/{api_key_id}` with the chosen value in the JSON body. Besides those three strings, null is the only other listed value, and a request does not have to include the field at all. The field is called `status`, one of the body parameters of the Update API Key endpoint.

```json
{"status": "inactive"}
```